**Briefing: rules on children and minors in the product-legal currency watch**

Children's online safety is one of the areas tracked in `references/currency-watch.md`, a reference file of the product-legal plugin in Anthropic's claude-for-legal repository. Everything below reflects the file's May 2026 verification.

*Federal privacy rules.* The 2025 amendments under the Children's Online Privacy Protection Act (COPPA) had a compliance deadline of April 22, 2026. The file summarizes four changes. Indefinite retention is prohibited. An information security program is mandatory. Disclosure to third parties that is tied to targeted advertising requires its own separate consent. The term "personal information" now takes in government IDs and biometric identifiers.

*Design codes.* An AADC is an age-appropriate design code. The UK AADC was in force. California's version, AB 2273, was enjoined, and the file asks readers to verify where *NetChoice v. Bonta* currently stands. Multiple other state laws in the AADC style were either pending or in force.

*Federal bills.* For KOSA, the Kids Online Safety Act, and other federal children's online safety bills, the file gives no status. It says the position changes frequently and should be checked.

*Overlap with AI disclosure law.* A rule about minors also appears under the file's heading on AI transparency and synthetic content. Nebraska LB 525 concerns chatbot disclosure to minors. It is named alongside California AB 2013, on training data disclosure, as one of the US state AI disclosure laws, and the file adds that there are others. Under the same heading, FTC guidance on AI-generated content and deceptive claims is flagged as something to verify for currency.